The Human Resources plugin for Claude Cowork is a bundle of 9 skills for HR work. Its skills cover five areas: recruiting, onboarding, performance reviews, comp analysis (compensation analysis), and org health reporting. Two of them, `/draft-offer` and `/comp-analysis`, apply directly to preparing a job offer for a candidate.